**Hi, first week with Managed Agents. A `write` call says `"allow"` under `auto`. Should I send a confirmation so it goes ahead?**

There is nothing to confirm, because the call has already run. In Claude Managed Agents, `auto` is the permission policy under which the server evaluates each tool call, and this combination on a tool-use event means that the server determined the call safe and it ran:

```json
"evaluated_permission": "allow",
"evaluation": {
  "type": "auto",
  "evaluated_permission": { "type": "allow" }
}
```

A `user.tool_confirmation` sent for an event whose `evaluated_permission` is not `"ask"` is rejected with a 400. Custom tools, which your own application executes, are the exception to "it ran": on an `agent.custom_tool_use` event, `"allow"` means that the call is yours to run.